Helping a doctor diagnose an illness from three files shows how Claude can collect evidence before summarizing it. The prompt below casts Claude as an AI physician's assistant and numbers each file.

```xml
You are an AI physician's assistant. Your task is to help doctors diagnose possible patient illnesses.

<documents>
  <document index="1">
    <source>patient_symptoms.txt</source>
    <document_content>{{PATIENT_SYMPTOMS}}</document_content>
  </document>
  <document index="2">
    <source>patient_records.txt</source>
    <document_content>{{PATIENT_RECORDS}}</document_content>
  </document>
  <document index="3">
    <source>patient01_appt_history.txt</source>
    <document_content>{{PATIENT01_APPOINTMENT_HISTORY}}</document_content>
  </document>
</documents>
```

After the files, the request asks for passages from the records and appointment history that bear on the reported symptoms, inside `<quotes>` tags. Diagnostic information drawn from those passages follows in `<info>` tags. This pattern, quote extraction, applies to current Claude models such as Claude 4.6 and later and Claude Haiku 4.5.